**Q: Measuring how long each workflow phase takes. What do I join on?** Also, all the phases that were open closed right when the run ended, which surprised me.

**A:** In Claude Managed Agents (beta), join `workflow_run.phase_ended` to `workflow_run.phase_started` using the end event's `phase_started_id`, which equals the `id` of the start event it closes. Both events include `workflow_run_phase_id` but omit the phase's name, so resolve that from the `phases` list in `workflow_run.created`. Your surprise has an explanation: besides marking the workflow leaving a phase, an end event is also sent when the run's end closes a phase still open. It doesn't report whether the phase's work completed, so a duration alone doesn't prove success.